**`error.type` and `error.code` in a `/v1/chat/completions` billing refusal**

`error.type` reads `invalid_request_error` when `/v1/chat/completions` refuses a request under Claude Platform OAuth linked billing (beta), and `error.code` holds the error type, for example `billing_error`. Specific codes such as `user_profile_not_billable` aren't sent. Match on the HTTP status together with `error.code`, and work through every documented error that fits, because the two `402` errors are indistinguishable here and the `403` errors are too. A `401` for an access token differs: it keeps the `/v1/messages` form and the `request-id` header on both endpoints.